**Worked example: one passing and one failing verdict in a RAG evaluation**

Two results from the end-to-end evaluation in the Claude Cookbook's Retrieval Augmented Generation (RAG) guide of July 2, 2024 show how to read judge output. The judge, Claude 3.5 Sonnet in the recorded run, compared each Generated Answer from Claude 3 Haiku with a reference Correct Answer. It replied in the form `<content><explanation>...</explanation><is_correct>true</is_correct></content>`, where `is_correct` is either true or false.

**Case 1: authenticating with GCP.** The reference gave a single step:

```
gcloud auth application-default login
```

The generated text contained that exact command and went on to describe using the SDK and making requests afterward. The judge found the authentication step identical in both and set `is_correct` to true.

**Case 2: how Opus and Sonnet handle missing information.** The reference, written for older Claude 3-era models, drew one contrast: Opus was more likely to ask the user for what was missing, while Sonnet tended to infer reasonable values on its own. The generated text did discuss how the two models treat missing information, but it never stated that contrast. It made claims about chain of thought, transparency and ambiguous queries, and it brought in Claude 3 Haiku, which was not relevant to the question. The judge set `is_correct` to false and named the missed distinction as the most important reason.

Both answers added material beyond the reference. In the first case the additions sat alongside the required fact, and in the second they replaced it.